**The `anthropic-version` header on Safety Cases API requests**

The `anthropic-version` header has to be sent with each Safety Cases API request. It is one of two things to verify when every request returns a 400 error. The other is that the Compliance API is on; if it isn't, follow "Set up the Compliance API" to turn it on. Check both, since the symptom alone doesn't show which one is missing.